A standard user who tries to install Claude Desktop for Claude for Government on a Windows device will see the install fail, since installing it yourself takes a local administrator. The cause is a Windows service that Claude Desktop's agentic workspace, Cowork, relies on. That service is registered by the `.msix` package from which the app is installed.